**Direct link for deleting Claude Enterprise Admin API keys?**

*Replacements are live and the old ones need to go. I looked for a menu called "API settings" in claude.ai and found nothing by that name.*

The page carries a shorter label. In claude.ai, open **Organization settings**, choose **API**, and go to its **Keys** section. The address is https://claude.ai/admin-settings/api-access.

There is a second place that does the job: the API keys page of admin.claude.com, at https://admin.claude.com/api-keys. Use whichever suits you.

You have the sequence right in switching integrations to the replacement keys before deleting. Do finish the cleanup, because a key created in claude.ai does not expire, and its secret works for anyone with a copy.